**`/run-skill-generator`**

`/run-skill-generator` is a bundled Claude Code skill that teaches `/run` and `/verify` how to build and launch your project. It gets the app running from a clean environment, captures what worked (the install commands, the env vars, the launch script), and commits the result as a per-project skill at `.claude/skills/run-<name>/`. Afterward, `/run`, `/verify` and any other agent in the repo follow that recorded recipe instead of rediscovering it. Run it once per project, and again if the build or launch process changes.